A computer science student installs Claude Code and learns that there are two ways to prove who he is: signing in with the Claude account he already has, or supplying a key. He holds a Pro subscription and only wants help with his own course projects.

Claude Code authenticates with Anthropic's servers through either OAuth tokens or API keys, and the two serve different purposes. OAuth, the method behind signing in to a Claude account, is intended exclusively for purchasers of the Claude Free, Pro, Max, Ultra, Team, and Enterprise subscription plans. It is designed for ordinary use of Claude Code and other native Anthropic applications, which is exactly his case, so he signs in with his account.

If he later builds a product or service on Claude's capabilities, he should use API key authentication through Claude Console or a supported cloud provider for that product.